**xlsx-author (earnings-reviewer plugin)**

xlsx-author is a skill in the earnings-reviewer agent plugin, found in Anthropic's anthropics/financial-services repository on GitHub. Its front matter describes it this way: "Produce a .xlsx file on disk (headless) instead of driving a live Excel workbook — for managed-agent sessions with no open Office app." The result of using it is therefore a saved spreadsheet file, and the sessions it targets are managed-agent sessions in which no Office application is open.